`messages.stream` and `messages.create` with `stream: true` are the two entry points for streaming a message in the Anthropic TypeScript SDK for the Claude API. The call `client.messages.stream(...)` comes with helpers, among them event handlers and accumulation of the message. The call `client.messages.create({ ..., stream: true })` hands back an async iterable of the stream's events and nothing more. It builds no final message object, so its memory use is lower.

```typescript
const client = new Anthropic();

const events = await client.messages.create({
  model: "claude-opus-5-6",
  max_tokens: 1024,
  messages: [{ role: "user", content: "Name three rivers." }],
  stream: true
});
for await (const event of events) {
  console.log(event.type);
}
```